**Our team has several GrowthBook projects and environments. I assumed the Growthbook plugin for Claude only touches flags and experiments and has nothing for that side of the setup. Correct?**

That assumption is mistaken. The GrowthBook MCP Server, published in the Claude marketplace as the Growthbook plugin by Ryan Feigenbaum, has four tools for this area. For environments there is `get_environments`, and for projects there is `get_projects`. SDK connections get two tools, `get_sdk_connections` and `create_sdk_connection`, whose names indicate that one retrieves connections and the other creates one. These four are listed with the server's feature flag and experiment tools for GrowthBook, the open source feature flagging and experimentation platform.